**Is IP allowlist management in Claude's Admin API generally available? I didn't set any beta flag in my `ant` commands, so I figured it was.**

It's a beta feature. You never typed a flag because the `ant` CLI adds the beta header on your behalf, and the SDK does the same. On the wire, every request to read or replace the allowlist must include two headers: `anthropic-version` and this one:

```
anthropic-beta: admin-ip-allowlist-2026-10-22
```

That requirement covers both `GET` and `POST` on `/v1/organizations/ip_allowlist`. If you later call those endpoints with your own HTTP client instead of the SDK or the CLI, you have to set both headers yourself on each request.